# Scenario: will a scheduled run prompt for a plugin server's tool in Claude Desktop on 3P?

A user schedules a task in the Claude tab that calls a remote MCP server from a marketplace plugin, at an hour when nobody is at the computer. Four things shape the outcome.

**The sign-in.** She signed in outside **Code** by clicking the server row's button (such as **Check status**) and then **Connect**. That covers tasks, chats, and scheduled tasks in the Claude tab on her device, even where Code is turned off. It does not approve tools: the run asks for approval as it does for other MCP tools with no `toolPolicy` entry.

**An administrator's `"allow"`.** A scheduled run counts as a session in the Claude tab, so `"allow"` can remove the prompt. The remaining conditions must also hold: the marketplace is in `allowedPluginMarketplaces`, the session is in **Manual**, no `"ask"` or `"blocked"` covers the tool, and the device's own Claude Code managed settings don't replace the organization's plugin server lists. A wildcard `"ask"` or `"blocked"` beats an exact `"allow"` on these servers, and in **Auto** the safety classifier reviews each call regardless.

**Her own saved approval.** If she once clicked **Allow for all tasks** for the tool, that approval covers unattended scheduled runs while `mcpScheduledTaskApprovalLifetimeDays` is unset, and the prompt says so. With the key set to any value, scheduled runs stop using such approvals.

**The write-tool setting.** Setting `mcpWriteToolsAlwaysAllowEnabled` to `false` affects tools that the server doesn't mark as read-only. Their prompts lose **Allow for all tasks** and Claude stops using saved approvals, but scheduled runs are the exception and still use them.